**Can my plugin point at files in a sibling folder?**

*We keep two Claude Code plugins side by side, and I'd love to share files between them with a `..` path in the manifest. Any reason not to?*

It won't load. Each component path in `plugin.json` has to resolve inside the plugin root, and a path with `..` is the usual way to end up outside it. Open `/plugin` and the **Errors** tab shows `<component> path escapes plugin directory: <path>`.

You can catch this earlier by running `claude plugin validate`, which reports `Path contains ".." which could be a path traversal attempt`. There is one more message to recognize: for a file named under `mcpServers` or `lspServers`, `path not read` tells you the path is either absolute or contains `..`.